`managedMcpServers` and `managed-mcp.json` are the two ways an organization supplies its own MCP servers to Claude Code, and both are largely exempt from the `allowedMcpServers` check. Every `managedMcpServers` entry skips it. A `managed-mcp.json` entry skips it when its values use no `${VAR}` expansion outside the `env` block. An entry that does expand a variable outside `env` isn't covered by this exemption. The exemption applies to the allowlist step, which runs after the `deniedMcpServers` check.